Wen is a QA lead who wants one instruction in a Claude Code plugin to start a pipeline run and follow it to the end. She has never written such a file.

She can study `commands/ci/build.md` from enterprise-devops, the sample plugin in the advanced example of the plugin-structure skill (plugin-dev plugin, Anthropic's anthropics/claude-plugins-official repository). The file opens with YAML frontmatter, a metadata block between `---` lines:

```markdown
---
name: build
description: Trigger and monitor CI build pipeline
---
```

A Markdown body follows with four steps. Validation checks prerequisites: branch status, uncommitted changes and configuration files. Trigger starts the build through the github-actions MCP server. Monitor tracks progress with real-time logs, test results and failure alerts. Report summarizes build status, test coverage, performance metrics and deploy readiness. After a successful build, the command offers to deploy to staging.